# Troubleshooting: a long Claude Code task does not run to completion

**Symptom: Claude stops early, or finishes without checking its work.** Three approaches are recommended for very long-running tasks. You can prompt Claude to verify with a background agent when it is done. You can use an agent `Stop` hook for deterministic checks, which is the preferred option for auditable workflows. You can also use the "ralph-wiggum" community plugin, but Anthropic does not review or sanction community plugins, so check with your administrator before installing one in a managed environment. A hook is logic that runs deterministically at a point in the agent lifecycle, and a `Stop` hook can also nudge Claude to keep going.

**Symptom: the task is blocked on a permission prompt.** In a sandboxed environment, use `--permission-mode=dontAsk` or `--dangerously-skip-permissions` to avoid the block. That advice is specific to sandboxed environments. The recommended alternative to skipping permissions entirely is pre-approving safe commands with `/permissions`.

**Symptom: `/sandbox` returns "not available."** The command opts into Claude Code's open-source sandbox runtime, which isolates files and network on your own machine. Sandboxing is off by default and may be disabled by organization policy, so your admin has likely not enabled it for your workspace.

**Symptom: critical instructions need restating after context compression.** Add a `PostCompact` hook, which can re-inject them after compression.

**Symptom: the main conversation fills with side work.** Offload individual tasks to subagents, which keeps the main agent's context window clean and focused. Appending "use subagents" to a request also has Claude put more compute on the problem.